**What inherits from `Anthropic4xxException`**

`Anthropic4xxException` sits above every 4xx exception in the Anthropic C# SDK for the Claude API. Its subclasses include `AnthropicBadRequestException` (400), `AnthropicUnauthorizedException` (401), `AnthropicForbiddenException` (403), `AnthropicNotFoundException` (404), `AnthropicUnprocessableEntityException` (422) and `AnthropicRateLimitException` (429). Because 429 is in that range, a clause for the parent class also matches rate-limit errors unless an earlier clause handles them.